Tool output in a Claude Compliance API local session transcript is returned as text only. When a tool produced non-text items, they are left out, an in-band marker gives the item count, and `truncated` becomes true. The same flag is true when a text item was shortened, and in that case the following query parameter requests the server maximum of approximately 1 MiB.

```
?tool_result_max_bytes=-1
```

The block that carries this output in `content`, along with `name`, `tool_use_id` and `is_error`, has the type `tool_result`.